**`get_mcp_status()` and `reconnect_mcp_server()`**

`get_mcp_status()` reports the status of all configured MCP servers and returns it as an `McpStatusResponse`. `reconnect_mcp_server(server_name)` retries the connection to an MCP server that failed or was disconnected, identified by its name. Both are async methods on `ClaudeSDKClient`, the multi-exchange session class of the Python Agent SDK.

```python
async def get_mcp_status(self) -> McpStatusResponse
async def reconnect_mcp_server(self, server_name: str) -> None
```